# Planning checklist: a Git repository of Cowork plugins

A marketplace is a catalog from which Cowork installs plugins, the packages that extend what Claude can do. Work through this list before pointing Cowork at a Git repository of plugin packages.

**1. Who adds the repository?**
For your own use, you do: select **Add marketplace** on the Plugins page and enter the URL. For distribution to everyone in a Team or Enterprise organization, an Owner syncs the repository from organization settings instead.

**2. Is the address in an accepted form?**
**Add marketplace** takes the standard URL or, for GitHub, a shorthand:

```
https://github.com/owner/repo
owner/repo
```

After that, the repository's plugins are listed alongside those from other marketplaces, and installing them works the same way.

**3. Does each plugin package fit the default limits?**

| Per package | Default limit |
| - | - |
| Size, uncompressed | 200 MB |
| Files | 20,000 |

**4. Does the marketplace fit the default limits?**

| Marketplace measure | Default limit |
| - | - |
| Repository archive | 512 MB |
| Plugins per marketplace you add | 1,000 |
| Marketplaces you can add | 25 |

The two sets of limits are checked against different things. A repository archive of 300 MB is under the 512 MB marketplace limit, but a single package in it that measures 250 MB uncompressed is over the 200 MB package limit. Likewise, a repository with only ten plugins is far from the 1,000-plugin limit, while someone who has already added 25 marketplaces has reached the default maximum.